# How to set up a lab on the Claude Team plan for scientists

These steps are for the head of a research group who wants discounted Claude Team seats for the lab.

**1. Check that you can apply.** Applicants are principal investigators (PIs), or people in an equivalent role, at accredited universities and nonprofit research institutes. The group's work has to be in the natural sciences, mathematics, computer science, engineering, or a related field.

**2. Start the application.** As the PI or lab lead, open the program page at claude.com/programs/team-plan-for-scientists and begin an application there.

**3. Verify your eligibility.** Your standing as PI is verified when you sign up, and you confirm your institutional affiliation as part of this step. Most applications are reviewed within seven business days.

**4. Watch for the approval email.** Once the application is approved, you get an email, and you can set up the workspace and send invitations right away.

**5. Invite your group.** A verified PI can add other members, including postdocs, graduate students, and researchers. Count heads before you start, because a group on this plan has at least 1 seat and at most 25.

**6. Turn on Claude Science.** The plan includes Claude Science, but it needs to be switched on. Someone with the Owner or Primary Owner role does this in Organization settings > Claude Science.